Permit searches for a film crew's shooting locations come back slowly, and the scheduling app's developer has a shortcut: paste each finished search into the `system` prompt so that Claude "can't miss it." Weather lookups go in as plain user text.

Both placements are wrong for an application that uses async tools on the Claude Messages API. There, a slow call gets a first `tool_result` with `status: "running"` and a late `tool_result` for the same call once the work is done. First results, late results and the output of every other tool during a running call all count as untrusted, because they can carry outside text with planted instructions. That output belongs inside `tool_result` blocks, not in `system` prompts or plain user `text` blocks. Keeping it there lowers the prompt injection risk but doesn't remove it.